Two failures landed in the same overnight log of a museum network's usage digest, and both were status 500 from Anthropic's Compliance API. One cleared on the second try, while the other failed all eight times. The developer wants to know in advance which kind she is looking at.

The `x-should-retry` response header tells them apart. A 500 that carries `x-should-retry: false` is deterministic: every attempt fails identically, so the job should stop resending. A 500 without that header is transient. Retry it with exponential backoff, which means waiting 1 second at first and doubling the wait up to 60 seconds.

```python
def wait_after_500(headers, attempt):
    if headers.get("x-should-retry") == "false":
        return None  # deterministic failure: do not retry
    return min(2 ** attempt, 60)  # attempt 0 waits 1 second
```